**Code, records and content: three Cirra AI Salesforce Admin skills compared**

Cirra AI Salesforce Admin is a Salesforce admin plugin in the Claude marketplace. Three of its skills, sf-apex, sf-data and sf-cms, create or change things, and each acts on different material. The descriptions below follow the plugin's listing.

| Skill | Material | Main actions |
|---|---|---|
| sf-apex | Salesforce Apex code | Generates and reviews code |
| sf-data | Salesforce records and SOQL queries | Executes and builds queries; inserts, updates, upserts and deletes records; merges duplicate groups |
| sf-cms | Salesforce CMS managed content | Creates, updates, clones, publishes, unpublishes, tags and searches content |

Each skill has features that the table does not show. For sf-apex, these are 2026 best practices and 150-point scoring. It works through the Cirra AI MCP Server and is meant for jobs such as writing classes, triggers, test classes and batch jobs in Apex.

With sf-data, described as a Salesforce data and SOQL expert, a user can state a query in natural language or supply raw SOQL. When it builds optimized queries, it uses selectivity analysis.

The sf-cms skill is described as a Salesforce CMS content expert. In addition to handling individual pieces of managed content, it manages CMS workspaces (also called spaces), folders and channels.

The word "update" appears in two of these descriptions with different objects: sf-data updates records, and sf-cms updates CMS managed content.